Session budgets in Claude Managed Agents (beta) cap the spend of a session, and dynamic workflow runs started in that session count toward the cap. The budget has to be set when the session is created, since an existing session can't be given one. Its amount is expressed in cents: a `max_list_cost.amount` of `"25000"` means $250.00, not $25,000, and `"500"` means $5. Runs pause once the session reaches the budget.